**An executor whose advice is always encrypted**

Readable advice never comes back when Claude Sonnet 5.5 is the executor, the model a Claude API request runs on, with the beta advisor tool. The plaintext advisor Claude Opus 4.8 is refused with a 400, as are Opus 4.7, Opus 4.6, Sonnet 5 and Sonnet 4.6. Eleven advisors remain for the tool's `model`: `claude-sonnet-5-5`, `claude-sonnet-5-6`, `claude-opus-5`, `claude-opus-5-5`, `claude-opus-5-6`, `claude-fable-5`, `claude-fable-5-1`, `claude-fable-5-2`, `claude-mythos-5`, `claude-mythos-5-1` and `claude-mythos-5-2`. All of them encrypt their output, so a successful consultation by `claude-sonnet-5-5` yields content of type `advisor_redacted_result`.